# Pairing session: the response that came back empty

Two developers were debugging an agent that uses async tools on the Claude Messages API. A slow call first gets a `tool_result` with `status: "running"`, and a late result follows when the work is done.

**Mira:** Claude answered job 12's first running result with an empty response, and we left that response out of `messages`. The job just finished. Do I append a message?

**Tomas:** Our last `user` message is still the end of `messages`, so the result goes there. A message holds one result per call, so replace the running block with the final result alone and keep the job ID in it:

```json
{
  "role": "user",
  "content": [
    { "type": "tool_result", "tool_use_id": "toolu_01", "content": "Job 12: 227 passed, 1 failed: test_login" }
  ]
}
```

**Mira:** If that message also held an answer to a wait call, could I tidy it away?

**Tomas:** No. It says how that wait ended. Every other block stays as it is.

**Mira:** What about the prompt cache?

**Tomas:** A late result normally lands at the end of `messages` and changes nothing cached. This case is an exception: after an empty or left-out response, it can invalidate the cache from the previous result on. The other exception comes right after a response that ends at a `compaction` block, where the loss can start at the call's latest result before the block.

**Mira:** And long waits?

**Tomas:** A wait that outlasts the cache's lifetime loses it. Before expiry, resend the request that Claude answered with the wait call, using `max_tokens: 0`, if the request is a kind that allows it.

**Mira:** We have thinking blocks in earlier responses and may adopt `thread`.

**Tomas:** Thinking blocks are supported. The `thread` field is supported with limits, so check its rules before changing an earlier message.